Handling electronic signatures and document signing workflows through plain-language requests to an AI assistant is the purpose that one Claude marketplace listing gives for its connector. That connector is Zoho Sign, also named the Zoho Sign MCP Server. Its listing includes an "Add to Claude" option and states that the server "lets AI assistants manage document signing workflows using natural language."